A PHP developer who wants Claude API calls to appear as OpenTelemetry spans needs to get the order of setup right. Find the earliest call made through `Anthropic\Client`, the client of the Anthropic PHP SDK, that you want traced. Somewhere ahead of that call, register an OpenTelemetry tracer provider. Registering the tracer provider first is the setup step that tracing of those SDK calls depends on.